Claude for Manufacturing, the plugin Anthropic launched on November 12, 2026, can help a technician diagnose a breakdown. The technician can have Claude read the sensor exports, repair notes, photos and manual. Claude then ranks the likely causes, and the technician checks them and decides on next steps.